**Q: Moving a whiteboard into a Zoom Whiteboard project is just a project update, so `whiteboard:update:project` should be the scope, correct?**

It isn't. The Zoom plugin's granular OAuth scopes reference, which lists the OAuth permission strings for Zoom API endpoints and ships in the partner-built Zoom plugin in Anthropic's knowledge-work-plugins repository, gives moves a scope of their own. "Move whiteboards to a project" uses `whiteboard:write:project_whiteboard`, and "Remove whiteboards from a project" uses `whiteboard:delete:project_whiteboard`. Both come with an `:admin` form as well: `whiteboard:write:project_whiteboard:admin` and `whiteboard:delete:project_whiteboard:admin`. The scope you named, `whiteboard:update:project`, is the one listed for updating a project's basic information.